Most of the Compliance API follows a default: bring a Compliance Access Key that has been granted the scope relevant to the endpoint. That default applies once the Activity Feed, the reading of flagged messages, and safety cases are set apart. A Console Admin API key, or one of the Compliance Access Keys that qualify (only some do), is accepted on the last of those, the Safety Case endpoints.